While drafting a request about a loyalty campaign, a CRM analyst named Dev is about to paste in a block of customer records that includes names and email addresses. He pauses and asks himself how much of it belongs in the prompt.

Adobe CX Enterprise Coworker, the plugin he is using from the Claude marketplace, addresses this on its listing: "If you include personal data in your prompts, only add what's necessary and only if you have the right to use it." Two conditions apply together. The personal data must be necessary for the request, and the person writing the prompt must have the right to use it. For Dev, that means leaving out any fields his question does not need, and including the remaining personal data only if he has the right to use it.